**Two clusters, two sequences**

Compare two teams adopting a new self-hosted Claude Managed Agents release while their sandboxes still need to reach Agent Sandbox `v1beta1`. One runs GKE 1.35, so it finishes the whole release upgrade and postpones the move until it has decided to keep that release. The other runs a recent 1.36 patch where GKE serves both APIs. It upgrades only the server chart, skips the upgrade guide's sandbox-chart `helm upgrade`, and follows its version's path: hold automatic upgrades and move immediately. The threshold separating the teams is GKE 1.36.3-gke.1767000.